A high school science teacher drafted one long set of instructions meant to make Claude handle her lesson plans, parent emails, quizzes, and lab reports all at once. She plans to save it as a custom skill, a package of instructions that teaches Claude a workflow.

The draft should be narrowed first. The best custom skills for Claude focus on one workflow rather than trying to do everything, and they solve a specific, repeatable task. Quiz writing alone is a good candidate. For that skill she should write clear instructions that Claude can follow, include examples when they help (such as two sample questions in her format), and define when the skill should be used. Skills work on the Free, Pro, Max, Ultra, Team, and Enterprise plans, with code execution enabled.